Library staff renew interlibrary loans through an old catalog program that has no integration, so a developer built an agent that works the screen with mouse and keyboard. It ran on Claude Sonnet 5 through Claude Models on Google Cloud (Google managed). She plans to change only the model ID to `claude-sonnet-5-5`.

The tool definition needs a look as well. The agent relies on the computer use tool, and its requests name the version `computer_20251124`. When Claude Sonnet 5.5 launched on September 28, 2026, that earlier tool was not accepted on two platforms: the Claude API and Claude Models on Google Cloud (Google managed). This was one of five ways that Claude Sonnet 5 code could break on the new model.

Moving the agent from Google Cloud to the Claude API would not help, since Claude Sonnet 5.5 refused `computer_20251124` there too.